The Anthropic Trust Center and the article "Use Claude Cowork safely" are the two places from which an organization assembles its security review packet for an enterprise deployment of Claude Cowork, the product in which users delegate multi-step tasks to Claude. The review belongs to the planning stage of Phase 1, the technical setup of the rollout. It does not have to finish before other setup work begins, because it can proceed in parallel with the rest of that phase.